A research computing administrator starts Claude Code on his SSH hosts through a launcher program. His cluster image already carries a Claude Code release a few patches ahead of the one that the desktop app asks for, and he would rather not roll it back. His institute deploys Claude Desktop with a third-party provider.

The relevant piece is the version check for an SSH host's `processWrapper` launcher. For third-party deployments, Claude Desktop v18.35363.2 (2026-12-04) changed that check so the launcher can start a later Claude Code release. Two conditions apply. The later release must be within 30 patches, and the launcher must pass the environment and every argument on. He should confirm that his launcher drops or withholds neither, and that the installed release falls inside the 30-patch range.